Priya, a developer advocate, is adding a sample program to Anthropic's Ruby SDK and also fixing a helper in the library itself. Both pieces branch on what kind of object they received, and she notices that existing code does this in two different styles depending on the folder.

The split is intentional. The `CLAUDE.md` guide in anthropic-sdk-ruby calls pattern matching the house idiom in `lib/` and `test/`, two directories that Sorbet, the static type checker, doesn't read. The typed examples use `case … when` instead. Those examples are checked by Sorbet in CI through `srb typecheck --dir examples`, on top of `rbi/`.

So Priya writes her helper fix under `lib/` and its test under `test/` with pattern matching, and she writes the branch in her sample under `examples/` with `case … when`.